**Claude Opus 4.1: retired, with a path for researchers**

Claude Opus 4.1 left service on the Claude API on August 5, 2026. All requests naming its ID, `claude-opus-4-1-20250805`, began returning an error on that day, and Anthropic recommended upgrading to Claude Opus 5 (`claude-opus-5`). One avenue stayed open: researchers can request ongoing access to Claude Opus 4.1 through the External Researcher Access Program.